**Response shape when listing a telemetry destination's workspaces?**

*Writing a typed wrapper. What are the top-level fields, and is anything nullable?*

There are two top-level fields in the response from the Claude API's List Telemetry Destination Workspaces endpoint, `GET /v1/organizations/telemetry_destinations/{destination_id}/workspaces`, which is a beta organization endpoint. The first, `data`, is an array of `BetaTelemetryDestinationWorkspace` entries. It holds the entries on the current page, ordered newest first. The second, `next_page`, is either a string or null: a string is the cursor for the following page, and null means you have reached the last page. Model `next_page` as nullable in your wrapper. Also allow for an empty `data` array, which is what a destination whose `workspaces.type` is `all` produces.